On Claude Opus 5.5, the `tool_choice` types `any` and `tool` return a 400 error. The `tool_choice` setting governs how the model selects among the tools supplied in a request. Anthropic directs developers to use the type `auto` together with strict tool use instead.

```text
tool_choice type any    400 error
tool_choice type tool   400 error
tool_choice type auto   use with strict tool use
```